Revenue by business segment for 8 quarters is saved right away to `/tmp/earnings-preview/segments.csv` when Claude prepares a single-company earnings preview. The file has this header:

```
ticker,period,segment_name,revenue,source
```

To obtain the data, Claude calls `get_segments_from_identifiers` with `segment_type="business"`, `period_type="quarterly"` and `num_periods=8`. The step is prescribed in Phase 5 of `earnings-preview-single`, a skill in the partner-built S&P Global plugin of Anthropic's anthropics/financial-services GitHub repository.